A resume-polishing site wants to cut off a departing subscriber instantly. Its shortcut is to remove the subscriber's record from Claude Platform and let the API refuse whatever comes next, with no change to the site's own request code.

Deleting a user profile, the record whose `uprof_` ID travels on an end customer's inference requests, doesn't work as an instant switch. For up to about 10 minutes after the delete, inference requests that carry the deleted ID can still succeed. After that window, the platforms that check the ID on every request reject them with a `400`. The user profile endpoints, meanwhile, return a `404` for the ID after the delete.

The site has to do the cutoff itself. On every platform, the application should stop sending the deleted ID. For a customer who leaves, it stops sending the ID first and then calls `DELETE /v1/user_profiles/{id}`.